**I've only just started building things with Claude, and I assumed Code with Claude was for advanced people only. Would the sessions be over my head?**

That assumption is mistaken. Anthropic says that Code with Claude, its series of developer events, has sessions tailored to your level whether you are just getting started with Claude or are already an experienced builder. The intended audience is defined by role rather than by experience with Claude: Anthropic designed the events for software developers, engineers, and technical leaders who are building with AI. A developer who is new to Claude fits that description, and so does a technical leader who has been building with it for some time.